**Claude Managed Agents: default choice, limited reach**

Claude Managed Agents (beta) is the surface of Claude Platform to use by default when the thing under construction is an agent. That default comes with an exception: Managed Agents is not offered on every platform. A developer therefore confirms that it is available on the platform they use before designing the agent around it. Where the platform lacks it, the default cannot be followed.